Early tool start, where an agent loop launches a read-only tool at its `content_block_stop` event in a streamed Claude API response, needs two safeguards. Before running the tool, validate the parsed input against the tool's schema. After the response finishes, look at the stop reason: keep the tool's result if it is `tool_use`, and discard the result for any other value.